**Catching up on a long Outlook conversation**

When a lengthy email exchange has piled up and you need to know what was decided, Claude can read it for you and report back the main points and the decisions made. A single request is enough, for instance "Summarize the email thread about the vendor selection process." Claude retrieves the messages from Outlook through the Microsoft 365 connector, which is available on all Claude plans once your Microsoft account is connected.